The Zoom Meeting SDK needs a video container to be ready before it begins rendering, and that requirement sets the timing for Custom UI setup on Windows. The partner-built Zoom plugin's Custom UI example (anthropics/knowledge-work-plugins) lists this first among its key gotchas: "Create Custom UI on CONNECTING, not IN_MEETING". In that example, the video elements are added later, at `MEETING_STATUS_INMEETING`, while the window, manager and `ICustomizedVideoContainer` are built when `onMeetingStatusChanged` fires with `MEETING_STATUS_CONNECTING`.